**Q: I like wrapping prompts in XML tags. OK to structure an Agent Skill's `description` with `<purpose>` and `<usage>` tags?**

Not in that field. The `description` in the YAML frontmatter of `SKILL.md` must contain no XML tags, so express the purpose and the usage as plain sentences. Two more validation rules apply. The value has to be non-empty, so a blank placeholder isn't valid while you draft, and it can run to 1,024 characters at most. The limit counts characters, not words.

```yaml
description: Fills PDF forms from spreadsheet data. Use when the user needs form fields updated.
```

That version carries the same two pieces of information without any markup.